# The standard `.env` keys for the Zoom Cobrowse SDK

The Zoom plugin is a Claude plugin for planning, building and debugging Zoom integrations. It is kept under `partner-built/zoom-plugin` in the `anthropics/knowledge-work-plugins` GitHub repository. Its Cobrowse SDK skill includes an environment variables reference, which names three standard keys for a project's `.env` file, the file that holds environment variables as name and value pairs.

Two of the three keys are required. `ZOOM_SDK_KEY` is used for SDK identity, and `ZOOM_SDK_SECRET` is used for SDK auth signing. The reference gives one location for both values: in the Zoom Marketplace, open the Cobrowse/Contact Center SDK app and go to App Credentials.

The third key, `COBROWSE_BASE_URL`, is optional. It overrides the SDK endpoint for a region or a tenant. Its value does not share the location of the two credentials. The reference points instead to the Cobrowse SDK documentation or to the tenant provisioning details.

| Variable | Required | Used for | Where to find it |
| --- | --- | --- | --- |
| `ZOOM_SDK_KEY` | Yes | SDK identity | Zoom Marketplace, Cobrowse/Contact Center SDK app, App Credentials |
| `ZOOM_SDK_SECRET` | Yes | SDK auth signing | Zoom Marketplace, Cobrowse/Contact Center SDK app, App Credentials |
| `COBROWSE_BASE_URL` | Optional | Regional or tenant SDK endpoint override | Cobrowse SDK documentation or tenant provisioning details |

A minimal `.env` file therefore has two entries, and a third is added when the integration needs a regional or tenant endpoint.